A veterinary group's staff assistant started with three routines and now needs twenty, from vaccine reminders to kennel scheduling. Its developer fears that every new routine will make each conversation heavier.

Agent Skills address this through progressive disclosure, meaning that content enters Claude's context only when a task calls for it. A Skill is a directory on a filesystem, headed by a `SKILL.md` file. At startup, only the `name` and `description` from each Skill's YAML frontmatter are pre-loaded into the system prompt. The body of `SKILL.md` and every other Skill file stay on disk until Claude opens them with bash Read tools.

The developer makes kennel scheduling one Skill and vaccine reminders another, each with a description that says what it does and when to use it. A kennel question then loads the kennel files, while the other Skills contribute only their metadata.